# How to Place a Signature Image with `/pdf-viewer:sign`

These are the steps that the `/pdf-viewer:sign` command of Anthropic's PDF Viewer plugin gives Claude for putting one signature on a PDF. The outcome is a signature image, not a certified or cryptographic digital signature.

1. **Collect the image.** Ask the user for a local path to a PNG or JPG of their signature or initials. If they lack one, suggest creating it and saving it to a known path.

2. **Open the document.** Call the `display_pdf` tool, or reuse an existing `viewUUID`. Look through the returned `formFields` for signature-type fields, because these carry a page and bounding-box coordinates.

3. **Choose the spot.** When a signature field exists, its coordinates are the target. When none exists, ask the user: "Which page, and where on the page? (e.g., bottom-right of page 3)"

4. **Add the annotation.** Call the `interact` tool with the `add_annotations` action and an annotation whose type is `image`:

   ```json
   {"action": "add_annotations", "annotations": [
     {"id": "sig1", "type": "image", "page": 3,
      "imageUrl": "/path/to/signature.png",
      "x": 400, "y": 700, "width": 150}
   ]}
   ```

   This example sets `width` to 150. Width and height can be omitted, in which case they are auto-detected from the image.

5. **Check the result.** Take a `get_screenshot` of the signed page and show it to the user. If the signature sits in the wrong place, move it with `update_annotations`.